An application that still targets a Claude 4-series model can check its ID against a short list. For Haiku the ID is `claude-haiku-4-5-20251001`, and for Sonnet it is `claude-sonnet-4-6`. Opus has more choices, running from `claude-opus-4-5-20251101` (Claude Opus 4.5, deprecated on Anthropic-operated platforms) through `claude-opus-4-6` and `claude-opus-4-7` to `claude-opus-4-8`. Only the two 4.5 IDs end in a date. These six are the 4-series models that the Messages API supports.